Nearly a year separates the tentative retirement dates of the two Claude Haiku models that Anthropic lists as Active, that is, recommended for use and fully supported. On Anthropic-operated platforms, the earlier bound is "not sooner than October 15, 2026", attached to `claude-haiku-4-5-20251001`. The later bound is "not sooner than October 7, 2027", and the model carrying it is `claude-haiku-5-5`.